**The Skills API paths on the Claude platform**

The Skills API reference on the Claude platform (platform.claude.com) arranges its endpoints in two groups. Skill-level endpoints, which create, list, get and delete skills, sit under `/v1/skills`. Version-level endpoints, which create, list, get and delete skill versions, sit under `/v1/skills/{skill_id}/versions`, where `{skill_id}` is a placeholder for the identifier of one skill.

```
/v1/skills
/v1/skills/{skill_id}/versions
```